A pulmonology fellow is curious about automated note extraction but has no dataset prepared and only a few minutes between clinics. The clinical-note-extract skill, part of Anthropic's experimental Claude for Healthcare plugin, includes material for a first run. Its `assets/` folder holds `sample-note.md`, a synthetic pulmonology note, and a `sample-schemas/` folder with two schemas, `pft.json` and `ade.json`. A schema is the list of variables the skill extracts. With the plugin installed, the fellow enters this prompt:

```
Use clinical-note-extract on the sample PFT case
```

The skill returns one record per note, with each field carrying its value and the verbatim text behind it. The plugin is provided for evaluation and is not validated for clinical use.